An outdoor-wedding planner's backend has a forecast function ready for Claude to call. The developer only wants the finished answer to put in an email, and she has been searching for the right method directly under `anthropic.messages`.

In the Anthropic TypeScript SDK the tool runner sits under `beta.messages`. It routes the model's inputs to the right tool and sends the results back to the model. Awaiting `anthropic.beta.messages.toolRunner()` yields the final message, whose output is read from `finalMessage.content`.

```typescript
import { betaZodTool } from "@anthropic-ai/sdk/helpers/beta/zod";
import { z } from "zod";

const anthropic = new Anthropic();

const weatherTool = betaZodTool({
  name: "get_weather",
  inputSchema: z.object({ location: z.string() }),
  description: "Get the current weather in a given location",
  run: (input) => `The weather in ${input.location} is foggy and 60°F`
});

const finalMessage = await anthropic.beta.messages.toolRunner({
  model: "claude-opus-5-6",
  max_tokens: 1000,
  messages: [{ role: "user", content: "What is the weather in San Francisco?" }],
  tools: [weatherTool]
});

console.log(finalMessage.content);
```